An application should store the conversation itself even when it uses message threads, the beta feature that lets the Claude API hold the history between requests. Threads are best-effort and short-lived, so a later request may fail with a 404 error. The application recovers by resending the whole conversation and beginning a fresh thread. The signal for this case is `error.details.error_code` set to `thread_not_found`.